**Why web fetches show as zero while searches are counted**

An agent in Claude Managed Agents (beta) may both search the web and fetch pages, yet its usage snapshot shows a count only for the searches. Each search adds to the session's list cost, the total at public list rates that a budget is compared against. Fetches have no per-request charge, so the platform does not meter them. Both numbers live under `server_tool_use` in the `session.usage` event: `web_search_requests` is the priced count, and `web_fetch_requests` is the field that stays at `0`.